The Claude Enterprise per-seat activation credits promotion enrolled organizations automatically. According to Anthropic's Claude changelog, no admin setup was required. The promotion was scheduled for June 2 to July 2, 2026, and it gave $1,000 in usage credits to each eligible new Claude Code or Claude Cowork user on a usage-based Claude Enterprise plan, with terms applying.